**Our app has admin-only actions and its own approval screen. Where does that logic live in an agent built on the Claude API?**

It lives in your harness, meaning the code that receives and handles the tool calls Claude emits. Claude doesn't know your application's security boundary, its approval policy or its UX surface, so gating, approval and rendering fall to you. The consequence for design is that the harness can act only on what a call's shape exposes. A bash call arrives as an opaque command string, shaped the same for every action. A dedicated tool arrives as a specific action with typed arguments, which gives your code something to check before it shows the approval screen.